A bookkeeper who also minds the sales records for a family print shop worries that asking for a deal cleanup will overwrite fields before she has read anything. In the cleanup example for crm-autopilot, a skill in Anthropic's Small Business plugin, the skill writes nothing to HubSpot while it walks its cleanup checklist. It first produces a numbered review list, and every item ends with one of three marks: "Propose" for a suggested write, "Flag only — no change" for something reported but left alone, or "No action" where nothing needs doing.

The list closes by asking which items to approve. In the example the question reads: "Approve items 1, 2, 4, 6 to write? Or specify which ones." The skill then waits. The bookkeeper could answer by item number, and only approved items would be written.